Managed Agents webhooks are a notification mechanism on Claude Platform. When a Managed Agents resource changes state, Anthropic can send an HTTP POST request to an HTTPS endpoint that you operate. They serve as an alternative to two other ways of following a resource: holding a server-sent events (SSE) stream open, and polling the API repeatedly to check for changes.